Among the things the Zendesk MCP Bridge plugin lets users do in Claude, three concern sorting and understanding tickets. Users can prioritize the tickets assigned to them, investigate a ticket's conversations and history, and create support summaries from live ticket data. These tasks run through the user's existing Zendesk account and permissions, and the plugin is listed in the Claude marketplace.